`storage_not_approved`, `human_review_exemption_not_approved` and `access_transparency_not_approved` are the approval error codes of Enterprise Frontier Safeguards (EFS) on Claude Platform. Anthropic can refuse a request with a 400 error in a workspace with EFS on, and `error.details.error_code` then holds one of the three. The code `access_transparency_not_approved` is not limited to that setting, since a platform's workspace without EFS can return it too.